The head of engineering at an industrial company joins a review of a technology firm her employer may acquire. Her question is how much the target spends on building its own inventions, and whether the briefing will show it.

The tear-sheet skill in the S&P Global plugin, in Anthropic's financial-services repository, covers this in its Corp Dev (corporate development) version. The financials query names research and development (R&D) expense alongside the other line items:

```
[Company] annual income statement revenue gross profit EBITDA operating income net income capex free cash flow R&D expense total debt cash and equivalents last 4 fiscal years
```

The skill treats R&D as especially important for this audience, because corporate development teams want to understand the target's investment in intellectual property. Claude is told to write the raw values immediately to `/tmp/tear-sheet/financials.csv`.